Before a travel agency launches its itinerary helper, the developer responsible has been tracking trial inputs and results in a growing spreadsheet and a few scripts, and keeping them in sync is tedious. The Evaluate feature in the Anthropic Console, announced on July 9, 2024, was built for this work. It lets developers test a prompt against a range of real-world inputs directly in the Console instead of managing tests by hand across spreadsheets or code. Anthropic's stated reason is that testing against varied real-world inputs can help build confidence in a prompt's quality before it is deployed to production. The developer can move the itinerary requests into Evaluate and check the prompt there ahead of launch.